A weather-data startup's agent downloads radar files to `/tmp`, starts a local preview server in the background, and writes finished maps to `/workspace`. Seventy minutes in, the maps are intact, the downloads are gone and the preview server doesn't respond.

This pattern matches the 1-hour limit in self-hosted Claude Managed Agents on Kubernetes and Docker Compose. After about 1 hour the sandbox stops, even mid-turn, and the turn continues in a new one that inherits only part of the work:

- Files in `/workspace` are kept, including any left by the tool call that was interrupted.
- Files in `/tmp` are lost.
- Unsaved changes to memory stores are lost.
- Background commands are not restarted.

The developer instructs the agent to download the radar files into `/workspace`, to check for partial files left by an interrupted call, and to start the preview server again if it is no longer running.